A project coordinator repeats "keep it brief, please" every time she asks Claude something in her team's Slack channel, and assumes a lasting change needs an administrator. With Claude Tag, which is Claude working in Slack on Team and Enterprise plans, channel members shape their own channel. Every Claude reply ends with a footer, and outside Grid-shared channels its Configure link opens a page for that channel. Anyone in the channel who is also in the Claude organization can adjust Claude Tag's behavior there. The page has two levers: the `How Claude participates` choice, which is the channel's volume knob, and `Channel instructions`, standing guidance read in every session there. Her brevity request belongs in the instructions. If `Channel member edits` is set to `Block`, the page is read-only for members.